Reviewing a pull request that adds tools to a Claude API project, Tunde, a backend lead, sees nested blocks full of `type`, `properties` and `required` keys. He assumes this is a format invented for chatbots and asks whether the team has to learn an AI-only notation.

They do not. The format is JSON Schema, a widely used data validation specification that has been around for years and is specific neither to AI nor to tool calling. The AI community adopted it because it is a convenient way to describe function parameters and validate data. In a Claude API tool specification, JSON Schema fills the `input_schema` part, where it describes the arguments of the function that Claude can call. A `get_weather` tool, for instance, uses it to declare an object with a required string property named `location`.